**What happens when the ranking reply has no number**

If the relevance rating from `claude-haiku-5-5` contains no digits, the Python ranking code in the Claude Cookbook guide "Summarization with Claude" records a score of 0.0 for that document. Otherwise it takes the integer or decimal matched by this search, where `get_text` is the guide's helper for reading the response text:

```python
re.search(r"\d+(?:\.\d+)?", get_text(response))
```

The collected scores are ordered from highest to lowest and limited to the first `top_k` with `np.argsort(ranked_scores)[::-1][:top_k]`. The caller receives a list pairing each document id with its score, which is the return value of `rank_documents`.